**Q: How does checking an agent's responses change between the basic and the standard enterprise level in Anthropic's Zero Trust guide?**

It moves from matching patterns to analyzing meaning. In Anthropic's "Zero Trust for AI agents" guide, the Foundation tier of output filtering scans an agent's outputs for patterns matching PII (personally identifiable information), credentials and sensitive business data. Detected sensitive content is blocked or redacted, and filtering events are logged. The Enterprise tier is semantic analysis of outputs before delivery. At that level the filter analyzes what an output means rather than just matching patterns, detects attempts to encode sensitive data, and identifies outputs that might enable social engineering. Each tier in the guide builds on the one before it, so the Foundation scanning is strengthened, not replaced.